**Worked example: one Deal Desk session, mapped to API calls**

Deal Desk is a workshop chat app over a team of M&A research agents, built on the Claude Managed Agents API. Its seven exercises cover the sessions API. This walkthrough follows a user through one session in exercise order.

1. The user opens the app, which lists existing sessions with `sessions.list`.
2. The user starts a new session. The handler calls `sessions.create`, supplying the agent, environment, resource mounts and vault.
3. The user types a request about one of the fictional target companies. It goes out through `sessions.events.send` as a `user.message` event. When the user defines an outcome inline, the same method carries a `user.define_outcome` event.
4. The app fetches the session with `sessions.retrieve`.
5. Activity appears on screen, since the UI streams every event from the session. The route `app/api/stream/[id]/route.ts` makes this work by combining `sessions.events.list` with `sessions.events.stream` and emitting SSE (server-sent events).
6. A gated tool call comes up, meaning one that needs the user's confirmation. The answer is sent with `sessions.events.send` again, this time as a `user.tool_confirmation` event.
7. The user removes the session, which triggers `sessions.delete`.

Along the way, the user can also tab into each sub-agent's thread. Participants do not write that part: per-thread event streams and a route that calls `threads.list` are provided. Two helper files also arrive complete. `lib/sse.ts` contains the SSE encoder, dedup and error bridge, and `lib/chat.ts` is the reducer that turns events into chat messages.